**After `pause_turn` I send a "please continue" message and the request fails. What should I send?**

*Chatbot habit, I suppose: I figured the Claude API always needs a user turn last. The error says `was found without a corresponding ... block`.*

Your "please continue" message causes the failure. A server tool is still waiting to run, since its `server_tool_use` or `mcp_tool_use` block has no result block, and the added user message keeps it from running. Remove that message so that the request ends with the paused response as an `assistant` message.

Check the end of the error text first, though. If it ends with ``but no `<name>` tool was provided`` or `is not available after the last message`, the request no longer defines the tool, and that case takes precedence.